**Long batch outputs fail on Claude Opus 5.6 despite the beta header**

*I send `output-300k-2026-03-24` with my batch requests and a big `max_tokens`. Why did they start erroring once I moved to Opus 5.6?*

Extended batch output isn't available on that model. On Claude Opus 5.5, the `output-300k-2026-03-24` beta header raises the output limit for batch requests. Claude Opus 5.6 is unaffected by the header, so the standard limit applies, and a request whose `max_tokens` exceeds it returns an error.

Lower the value so that batch output stays within the standard limit. When searching your code, remember that the spelling depends on the SDK language: Java and PHP call the parameter `maxTokens`, while C# and Go call it `MaxTokens`.